Gabriel, a site reliability engineer, picked a saved environment for a new session in the Code tab of Claude Desktop, where his prompt box appears in the middle of the window. Now he has changed his mind about where Claude should run, but the menu for choosing between his computer and the cloud has vanished.

That menu is **Runs on**, and in the centered prompt box layout it comes back when he opens the folder menu, the first control under the prompt box, and switches away from the environment he selected. The step depends on the destination. To work on his computer or in the cloud, he selects **Open a folder** and chooses a folder. To work on an SSH machine or a WSL distribution, he selects its name under **Environments > Other machines**.